A customer of a plant nursery types "thanks, that's all," and the shop's chatbot checks inventory and looks up the weather before saying goodbye. The behavior appeared after a move to a Claude 4.6 model. Buried in the system prompt is an old line: "ALWAYS use your tools and be extremely thorough."

That line is anti-laziness prompting, guidance written to push an earlier Claude model toward more tool use or more thoroughness. Claude 4.6 models are more proactive, and they might overtrigger on instructions that previous models needed. A nudge that once produced a reasonable amount of tool use can now produce too much.

The remedy in the Claude API integration is a prompt edit: reduce that guidance. The developer softens or cuts the emphatic line and instead describes specifically the behavior the shop wants.